**A tutorial I'm following keeps saying "prefill the response." What does that mean, and is it something I should learn for Claude?**

Prefilling is a prompting technique in which you write the opening of Claude's reply yourself, send it as a partial assistant message, and let the model carry on from your words. For new work you can mostly skip it. Model intelligence and instruction following have improved to the point where most jobs that once called for a prefill no longer need one. Starting with Claude 4.6 models and Claude Mythos Preview, a prefill on the last assistant turn isn't supported at all, and the Claude API answers such a request with a 400 error. Earlier Claude models still allow it, so check which model your tutorial was written for.